**Handing a refused turn to another model**

When a model refuses a request in the beta Claude Messages API (POST `/v1/messages`), a second model can sometimes pick up the turn, but only within five minutes of the refusal. The retry has three requirements: `model` names a permitted fallback target of the refusing model, `fallbacks` is omitted, and `resumption` is `{"type": "enabled", "token": "..."}` holding the opaque token from the refusal. That token appears in the refusal's `stop_details.resumption` when it has this shape:

```json
{"type": "available_on_other_model", "token": "..."}
```

The object is called `BetaResumptionAvailableOnOtherModel`.